**Q: I want Claude Code to pause a tool call and ask me something before it goes ahead. Sometimes I'd rather supply the result myself and skip the tool. What handles that?**

A mod does. A mod is a Claude Code plugin whose JavaScript or TypeScript handlers are called on events such as a tool call, and a handler can change the event or take it over. That lets a mod step into a tool call or a request. For example, it can:

* Hold a tool call while it asks the user a question
* Answer a tool call without running the tool
* Send one request to a different model

The first two cover your cases. Remember that a mod is code running with your permissions.